# Worked example: removing a feature flag in two weeks with Claude Code

Priya has just shipped a rollout behind a feature flag and wants the flag removed once the rollout finishes. She uses a cloud scheduled task, formerly called a routine: a saved Claude Code prompt with repositories and connectors that runs in the cloud while her laptop is closed. The feature is in research preview on Pro, Max, Ultra, Team and Enterprise plans.

The cleanup should happen once, so she wants a one-off schedule, which runs the task a single time at a specific timestamp. The same kind of schedule fits a reminder later in the week or follow-up work after an upstream change ships.

In a Claude Code CLI session she types:

```text
/schedule in 2 weeks, open a cleanup PR that removes the feature flag
```

Typing `/routines` would work too, since it is an alias of `/schedule`. On her first attempt Claude replies that it can't connect to her remote claude.ai account. That reply, like one asking her to authenticate, means nothing was saved, so she resolves the problem and runs the command again.

This time Claude walks through the information that the web dialog collects. It works out "in 2 weeks" from the current time and confirms the absolute timestamp with her before saving the task to her account. The run will count against the same hourly limit as other scheduled runs.

After the run, the task turns itself off and the web UI labels it **Completed**. The rollout turns out to need more time, so Priya opens the task's edit dialog on the web and selects **One-time** (her colleague's dialog says **Once**). She enters a new date and time in her local time zone and saves.